**Deferred results for code execution calls**

A deferred code execution result occurs on the Claude API when Claude calls a client tool, meaning one the application runs itself, alongside the code execution tool. That response contains the code execution call but not its result. Once the application has sent back `tool_result` blocks for its client tools, a later response delivers the sandbox result.